Grace evaluates translation quality and records which model produced each document. Her harness writes down the model it expected each helper agent to use, but she worries that a swap partway through a turn would make her records wrong.

Her harness is built on the Claude Agent SDK for TypeScript, where the Agent tool runs subagents, the helper agents that take on delegated work. In version 0.3.212, Agent tool output began including the resolved model when a mid-turn model swap changed the subagent's model. On that version or later, Grace can inspect the Agent tool's output after each delegation and, when a resolved model is reported, record it in place of the one she assumed. The addition covers the case of a mid-turn swap, so her harness shouldn't count on finding it otherwise.